**Q: We distribute a skill inside a Claude Code plugin. Can CI fail the build when someone's edit makes the skill worse?**

Yes, with `claude plugin eval`. For a skill that ships in a plugin, the command runs every prompt in an isolated session, both with the plugin and without it, and scores the results using graders. You can define those graders yourself or let the tool write them for you. When the score falls below a threshold, the command exits with a non-zero code, which is what lets you gate CI on it. Keep in mind that its eval format is not interchangeable with the `evals/evals.json` format used by the skill-creator plugin.